A technical writer uses Claude Code in her terminal to pull up web pages while she drafts release guides. Her administrator notices a call to Anthropic each time a page is fetched and asks whether those are crash reports.

They aren't. A Claude Code terminal session under Enterprise Admin Console settings sends no error reports. The calls come from the WebFetch domain check: for each page, the session sends the page's host name to `api.anthropic.com`.

An administrator who doesn't want host names sent can turn on **Skip WebFetch domain check** in the Enterprise Admin Console. With that setting on, sessions no longer send page host names to `api.anthropic.com`. Left off, the check applies to each page that the writer's session fetches.